**Tracking down an emailed Claude invoice**

Nobody has to request invoice copies for a web-purchased Claude Pro, Max, or Ultra plan, because each one is sent automatically to the billing email address. When an older invoice is buried among other messages in that mailbox, a search on the subject finds it. The wording to search for is "Your receipt from Anthropic."